**Keeping large root lists off every MCP request**

Sending a potentially long list of roots with each request would add weight even when the server has no use for it. The Model Context Protocol (MCP) proposal SEP-2575, Final and dated 2025-06-18, avoids that cost by giving roots no place among the `_meta` fields that accompany every request, in line with its "pay as you go" principle. A server needing the client's roots is required to ask for them through SEP-2322's MRTR mechanism for inline server-to-client interactions, specifically `ListRootsRequest`. Check the current specification for later revisions.